**Q: Where exactly do I put the switch that makes Claude Code combine our managed settings sources?**

Put `managedSourcesBehavior` in the highest-priority source you deploy:

```json
{
  "managedSourcesBehavior": "merge"
}
```

If a machine doesn't receive server-managed settings, set the key in that machine's MDM profile too. Placement matters because Claude Code reads this key from the source it would select under the default `"first-wins"` mode, or from a higher-ranked source that sets the key.

The setting is managed-only and requires Claude Code v2.1.242 or later. Turn on `"merge"` only when developers can't create or edit an MDM policy or managed settings file on their machines, since entries from lower sources, such as `permissions.allow` rules, get added to the policy.